**Hooks entry in the Claude Code VS Code command menu**

**Hooks** is an entry in the command menu that opens when you type `/` in the Claude Code VS Code extension's prompt box. It requires extension v2.1.269 or later and shows the session's hooks by event. You can use it to add, edit or remove hooks saved in your user, project and local settings files. Hooks from other sources, such as managed settings or plugins, can't be edited there.